A `try`/`except` around a tool call is not enough to catch a failing tool in a Python MCP (Model Context Protocol) client. When the tool itself fails, `call_tool` in the Python MCP SDK raises nothing and hands back a result as usual. An `MCPError` is raised in a different case, when the call doesn't go through, for example because the server rejects it or the connection closes. To notice that the tool failed, the client has to inspect the returned result and check `result.is_error`.